**`session.status_idle` and the end of a Managed Agents turn**

`session.status_idle` ends a turn for the Claude Managed Agents reference custom tool loop in Python (3.11+, `anthropic` 2.19.0+, beta sessions API) only if `stop_reason.type` differs from `requires_action`. The loop then sets its `done` flag and empties `calls`, its dict of pending tool calls. Three events set `done` back to false, and termination or deletion of the session also empties `calls`.

```python
match event.type:
    case "session.status_idle":
        done = event.stop_reason.type != "requires_action"
        if done:
            calls.clear()
    case "session.status_running" | "user.message" | "user.define_outcome":
        done = False
    case "session.status_terminated" | "session.deleted":
        calls.clear()
```